A bowling center's league assistant needs only standings and lane availability, yet the setup script copies all 45 operations from the in-house MCP (Model Context Protocol) server onto the agent. With Claude Managed Agents (beta), where a self-hosted sandbox worker serves those operations as custom tools, declare only the tools you intend the agent to use. Each declared tool brings its name, description, and results into the model's context as untrusted text that can influence how the agent uses its other tools.

In Python, filter the server's list before passing it to `client.beta.agents.create`:

```python
WANTED = {"get_standings", "list_open_lanes"}
listed = await mcp_session.list_tools()
custom_tools = [
    {
        "type": "custom",
        "name": t.name,
        "description": t.description or t.name,
        "input_schema": t.inputSchema,
    }
    for t in listed.tools
    if t.name in WANTED
]
```

Custom tools default to `always_allow`, and this code sets no `permission_policy`, so add one to each tool.